**Q: Raising the thinking budget on a Claude 4.5 managed agent: possible?**

*Managed Agents, Claude 4.5 model. Want more thinking tokens. Where's the knob?*

There isn't one. When an agent in Claude Managed Agents runs on a Claude 4.5 model, the service enables manual thinking on its own. Manual thinking is the budget-based mode, in which the model reasons against a token budget before answering. That budget is fixed, and you can neither raise nor lower it.

The Messages API differs: there, extended thinking on a supported model such as Claude Haiku 4.5 lets you choose `budget_tokens` per request. For Managed Agents, the setting to use instead is effort on the agent's model. On models newer than Claude 4.5, Managed Agents drops the fixed budget and uses adaptive thinking.